**Q: Our sales managers don't have BigQuery access, but I do. Is there some way in Claude Data for them to see my revenue dashboard's numbers anyway?**

Yes, that is what live sharing does. It's a beta feature of Claude Data that lets people in your organization view a dashboard's results through your connections, including saved results. Without it, a shared dashboard loads data with each person's own connections.

Be aware of the consequence: live sharing runs on your access to BigQuery, so anyone you share the dashboard with sees those results whether or not they can reach the source themselves. Look over what the dashboard displays before sharing it this way. Live sharing is on by default on Team plans and off by default on Enterprise plans, where owners control it in Organization settings > Artifacts under **Data**.